Users of a podcast show-notes generator pick their Claude model from a dropdown, and a separate "hurry" switch asks for quicker output. Some combinations work, while others fail outright. The switch sends `speed: "fast"`, which opts into fast mode, and the outcome depends on the model. If the model supports fast mode and the request runs at fast speed, the response shows `usage.speed` as `"fast"`. If the model lacks support, the request returns an error. Claude Opus 4.6 is the special case: with the `fast-mode-2026-02-01` beta header it runs at standard speed instead of failing, except on Claude Models on Google Cloud (Anthropic managed), where it returns `400`.

On the Claude API's Messages API, fast mode is available for Claude Fable 5.2, Claude Mythos 5.2 and Claude Opus 5.5, and in research preview for Claude Opus 5. The app should enable the switch only for supported models.